Most lines of a conversion script scrolled by cleanly at a hotel concierge service, but two patches were refused, and the developer is tempted to call it close enough. The service runs self-hosted Claude Managed Agents on Google Kubernetes Engine (GKE). The script is step 4 of the move from Agent Sandbox `v1alpha1` to `v1beta1`: a cluster-wide loop over all sandboxes, sandbox claims, templates, and warm pools that runs this on each object:

```bash
kubectl -n "$namespace" patch "$type" "$name" --type=merge -p '{}'
```

Step 4 has a precise finish line. The developer fixes the cause of each refused patch and repeats the loop until every line ends in `patched (no change)`.

Skipping the two objects carries a lasting cost. Kubernetes doesn't check that step 4 finished before step 5 records `v1beta1` as the only stored version, and once `v1alpha1` is gone, a missed object can't be read or deleted.